**What is Anthropic's "Scaling Claude with Cost Controls" webinar, and how long does it run?**

"Scaling Claude with Cost Controls" is an on-demand webinar from Anthropic that runs 45 minutes. Anthropic describes it as a practical session on cost controls for Claude Enterprise. Important settings are demonstrated throughout the session, and it also discusses how best to think about deploying Claude across an organization. The featured speaker is Mark Dominguez, who works in Customer Success at Anthropic. Much of the content concerns consumption pricing and how a single admin can keep that spend predictable with a lightweight setup of controls and reporting tools.